**Questions and answers on "The path forward"**

**What is it?**
"The path forward" is Chapter 04 of the 2026 State of AI Agents Report, a guide on claude.com. Its theme is driving AI agent adoption in 2026, and it treats leader optimism, barriers, employee time and plans for more complex agents. Results are given for Startups & SMBs, Mid-Market and Enterprises.

**Were leaders positive about agents?**
Among director-level and more senior decision makers using only off-the-shelf AI agents, 54% were very optimistic about the role agents would play at their organization in 2026, and 42% were somewhat optimistic. Neutral, somewhat pessimistic and "too early to say" took 1% apiece.

**Which barriers ranked below the top three?**
Respondents reported having met or anticipating security or compliance concerns (40%), employee resistance or training needs (39%), a lack of internal expertise or skills (35%), and an unclear ROI or business case (20%).

**What did employees do more of after agents were deployed?**
Learning new skills was named by 70% of respondents, strategic or creative work by 66%, and building relationships with clients or colleagues by 60%. Routine or repetitive tasks also took more time according to 56%.

**What did organizations plan to build over the next year?**
Multi-step agents within single departments led with 39%. Cross-functional projects drew 29% (38% among enterprises). Agents for repetitive single-step tasks such as data entry or basic customer queries drew 16%, and autonomous agents for strategic initiatives requiring minimal human oversight drew 13%. Three percent had no plans to build or implement agents.